Sending several results for one custom tool call in the Claude Messages API requires `status: "running"` on the first of them. Wording alone doesn't make the call async. The block below ends its call, because a result without `status` is final:

```json
{
  "type": "tool_result",
  "tool_use_id": "toolu_example",
  "content": "The job has just started."
}
```

Any later result for `toolu_example` is a second result for an ordinary call and has to be dropped. If it stays, the API returns the 400 error "unexpected `tool_use_id` found in `tool_result` blocks".